**A localhost `url` can't select a page**

The `url` field in `.claude/launch.json` chooses the address that the Claude Desktop Code tab previews, but a localhost value is limited to the server's origin and can't contain a path. It therefore can't point at a specific page of your local app. Set it to the origin alone, as shown here, and once the preview opens, ask Claude to navigate to the page you want.

```json
"url": "https://localhost:8443"
```